**Questions and Answers: How NRI Chooses Models for Its Clients**

**Does NRI rely on standard LLM benchmarks alone?**
No. The description of NRI's Code w/ Claude 2026 session says that NRI goes beyond standard benchmarks for large language models (LLMs). It runs its own model evaluations from a business perspective, and these cover different industries and types of business.

**Is the evaluation a one-time exercise?**
By the same account it is continuous. NRI keeps evaluating so that clients get the right model for each release.

**How early did NRI start examining Claude?**
The session description says that NRI assessed Claude's enterprise suitability "from the earliest stages."

**What is NRI's connection to Amazon Bedrock?**
NRI became one of the first certified Amazon Bedrock resellers in Japan, according to that description.

**Where does NRI present this approach, and who speaks?**
Yuki Kitamura, General Manager, presents it at Code w/ Claude 2026. The session's full title is "How NRI picks models with business-task benchmarks: A continuous eval loop for enterprise adoption," where "eval" abbreviates evaluation.

**What else does the session include?**
As part of what the description calls NRI's evaluation-first approach, Kitamura shares frameworks for evaluation-driven design in the agentic era.